**Self-test: Message Batch results**

These questions concern the Message Batches API, which runs groups of Claude API Messages requests asynchronously. Each answer follows its question.

**1. One request shows `canceled` and a request in another batch shows `expired`. Which of them reached the model?**
Neither was sent to the model, and neither is billed. The labels record why. A `canceled` result means that the user canceled the batch before the request could be sent. An `expired` result means that the batch ran into its 24-hour expiration first.

**2. A teammate can't download a finished batch's results in the Console. Must the results be missing?**
No. Console downloads are available only where the organization's permissions allow them. The Message Batch object also has a `results_url` property, which points to the downloadable results.

**3. Which API version do the results use?**
They use the version of the request that created the batch.

**4. A batch built with Resumable Messages ended, and every result is `succeeded`. Is every turn complete?**
That can't be assumed. With Resumable Messages, `succeeded` can label a paused turn. Inspect the results for pauses and resume those turns without delay, because a resumption token can expire shortly after the batch ends.

**5. A scheduled job collects results long after the batch ends. Which answer above matters most?**
Answer 4 does, if the requests use Resumable Messages, since a late job can find that a paused turn's token has expired.